**Reviewing a PR that upgrades us from Claude Opus 5 to Claude Opus 5.6. Which specs change and which stay put?**

Four headline specs change and two don't. MTok means million tokens.

| | Claude Opus 5 | Claude Opus 5.6 |
| :-- | :-- | :-- |
| Input / output per MTok | $5 / $25 | $4 / $20 |
| Thinking | Adaptive | Adaptive (always on) |
| Default effort | `high` | `medium` |
| Knowledge cutoff | May 2026 | Oct 2026 |

Both models have a 1M-token context window and a 128K max output on the synchronous Messages API. Adaptive thinking lets the model decide how much to think, steered by the effort parameter. Check that parameter in the PR: Claude API code that relied on the default goes from `high` to `medium`.